**I run finance for a small company and a colleague told me the Campfire integration for Claude only works if you type structured queries, and that it just looks numbers up. Is that right?**

That doesn't match what the Campfire listing in the Claude marketplace says. According to the listing, you can ask questions about projects, contacts, and financials in your Campfire ERP (enterprise resource planning system) in natural language. The listing also describes uses beyond looking up figures: creating board decks, generating insights from your data, and making informed decisions "as a native part of your AI workflow." Those capabilities are the listing's own description of the integration.